**Clinical Trial Forecast: fields that mark a web-built record**

In the Clinical Trial Forecast skill from Anthropic's anthropics/life-sciences repository, a trial record built from web search uses the `trial_record` shape of reference/schemas.json. It carries this label:

```
"source": "web search (not the registry)"
```

It also has `"fetched_at"`, the usual timestamp, and `"field_sources"`, which gives, for each field Claude filled, the URL or URLs that state it. Records of this kind appear only in runs that may use web search but have no registry connector and no web fetch.